Claude's financial services skills were added by Anthropic just after it launched Agent Skills, to make Claude more useful for finance professionals. DCF model builder constructs discounted cash flow models with WACC calculations and sensitivity analysis. Comparable company analysis generates comps tables with multiples and benchmarking. Earnings analysis processes quarterly results and creates investment update reports. Initiation coverage builds research reports with financial models. Due diligence structures M&A analysis with standardized frameworks. Pitch materials creates client presentations following industry standards.